After a weekend of thinking, Darius, who runs product for a restaurant ordering tool, wants to move the loyalty feature above the kitchen display work. He enters this in Anthropic's product-management plugin:

```
/roadmap-update move loyalty ahead of kitchen display
```

The roadmap-update skill tells Claude that when reprioritizing, it should always ask what changed. The skill's reason is that "Priority shifts should be driven by new information, not whim." Its workflow names the kinds of change to ask about: new information, a strategy shift, a resource change or customer feedback.

Darius should come with an answer, such as survey results from restaurant owners. The workflow then has Claude apply a prioritization framework if helpful and show a before/after comparison of the order.